# One storage layer, two read paths: reference data in Anthropic's fraud-detection skill

The fraud-detection skill in the healthcare plugin of Anthropic's anthropics/healthcare repository keeps all of its reference tables in a single DuckDB database file, each as a named table:

```
~/.claude/data/healthcare/fraud-detection/data-cache/reference/<q>/reference.duckdb
```

Setting the `$CLAUDE_HEALTHCARE_DATA` environment variable overrides the parent directory, `~/.claude/data/healthcare`. Provenance is recorded beside the database in `reference.meta.json`, under the fields sourceUrl, release, rows and fetchedAt.

Not all reference material goes into the database. `reference.duckdb` is for keyed tables that detectors join against, on keys such as HCPCS codes, NPI provider identifiers, ICD-10 codes and county. Prose without a key, such as the NCCI manual and MLN articles, has no table. It stays on disk as `policy/*.{pdf,txt}`, where the adjudicate prompts cite it by name and nothing queries it by key.

The raw source files, the CSVs and unzipped TXTs, also remain on disk next to the `.duckdb` file and are never deleted. Their role is to be the audit trail, and nothing depends on them.

How the data is read depends on the reader. Detectors, `source-row.js` and anything cited use `query()` from `duck.js`, an exact, indexed lookup that fetches one row rather than grepping 50 MB. The Discovery and Synthesize agents have more latitude. They may grep the raw files, or inspect a table from the command line:

```
duckdb … -c "DESCRIBE t; SELECT * LIMIT 5"
```

The DuckDB command offers the same discoverability while spending far fewer tokens.